Each tool call from Claude creates two jobs for an application that handles calls itself: reading what Claude called and sending back a correctly formatted result. The reading is done by parsing a `tool_use` block. The reply is formatted as a `tool_result` response. Developers take on these jobs directly when they use a manual loop, which is the recommended choice over the beta SDK tool runner for human-in-the-loop approval, custom logging or conditional execution.